The `env` block in a Claude Code settings file takes precedence over a shell export of the same variable. If `ANTHROPIC_BASE_URL` is exported in your terminal and also set in a file such as `~/.claude/settings.json`, Claude Code uses the value from the file to reach the LLM gateway, the proxy your organization runs in front of the model provider. The `/status` command shows the base URL and the credential source that the session is actually using.